On a second `registration_pending` in a row, meaning that the Claude Plugins API again stored the files without finishing skill registration, read that response's `x-should-retry` header. With `true`, the server treats the failure as temporary: wait for the time in `retry-after` and upload again, stopping at a limit of your own because every upload adds a version. With `false`, stop and contact support with the `request_id`. If the re-upload succeeds instead, continue with the version in its response.